Wrong signs or incomplete ranges are the listed cause when IRR or another return figure is in error in a Leveraged Buyout (LBO) model. The checks against this are that the investment appears as a negative cash flow, proceeds appear as positive ones, and the formulas for IRR and MOIC (total proceeds divided by total investment) cover complete ranges. Exit/terminal values must be calculated correctly as well. Both the diagnosis and the checks belong to the lbo-model skill, published in the model-builder plugin of the anthropics/financial-services repository.